# Joining the two halves of an interrupted Claude reply

An app that streams a reply from the Claude Messages API receives the text a few words at a time. If the stream breaks, the app can send the text it saved back to Claude and ask for the remainder. This technique handles text only and requires Claude 4.6 or a later model. It leaves the app with two strings, the saved text and the resumed text, which have to be combined into one reply.

The position of the break determines the correct join. When the saved text ends with "appears as" and the resumed text opens with "a single", the break fell between words, and a space produces "appears as a single". When the saved text ends with "and distri" and the resumed text opens with "butes", the break fell inside a word, and adding nothing produces "and distributes". A space there would split the word.

An app can avoid guessing by removing the final word of the saved text before it resumes. The saved text then ends on a whole word. At join time the app restores the space, except when the resumed text already begins with a space or punctuation. The method suits languages that separate words with spaces.

Removing the word has a consequence for the display. The user has already seen that word, and Claude 4.6 and later models may continue with the same word or choose another. The app should therefore replace what is on screen with the joined reply.

A correct join does not guarantee clean prose, because resumed text sometimes repeats a phrase. Testing with the kinds of questions the app's users ask shows how the resume logic behaves on them.